**Q: We pin old versions of the Anthropic TypeScript SDK across several services. Which release added each Claude model between April and July 2026?**

These releases of the Anthropic TypeScript SDK added model support in that period, from mid-April on:

- `claude-opus-4-7`: version 0.90.0 (2026-04-16)
- `claude-opus-4-8`: version 0.100.0 (2026-05-28)
- `claude-mythos-5` and `claude-fable-5`: version 0.103.0 (2026-06-09)
- `claude-sonnet-5`: version 0.108.0 (2026-06-30)
- `claude-opus-5`: version 0.115.0 (2026-07-24)

Earlier that April, version 0.84.0 (2026-04-07) had added `claude-mythos-preview`. A service on 0.115.0 or later includes all of these additions. Check your older services for deprecated models as well, because version 0.89.0 (2026-04-14) marked Sonnet and Opus 4 as deprecated.